Support for older 32-bit Android devices is the one condition under which the Zoom plugin's SDK Size Optimization guide says a Zoom SDK app should include a second CPU architecture in its build. Its reasoning is that most Android devices from 2017 onward run `arm64-v8a`. An app that must reach those older devices writes `abiFilters 'arm64-v8a', 'armeabi-v7a'` in Gradle, and the added architecture is `armeabi-v7a`.